Retrieval performance and end-to-end performance are evaluated separately in Anthropic's claude-cookbooks Retrieval Augmented Generation (RAG) cookbook, which uses the Promptfoo tool for both. To look at the retrieval system by itself, the cookbook relies on the config file `promptfooconfig_retrieval.yaml`. To assess how the whole system performs from end to end, it relies on a second config file, `promptfooconfig_end_to_end.yaml`.